"My engineering colleague says Opus 4.8 holds a million tokens, so why would I plan around less?" asked Priya, a product marketer who chats with Claude on an Enterprise plan. Her colleague was describing Claude Code, where Claude Opus 4.8 does have 1M tokens. In chat, the context window (the token capacity of a single conversation) is different. On paid plans (Pro, Max, Ultra, Team, Enterprise), five models have a 500K token context window when chatting with Claude: Claude Fable 5, Claude Opus 4.8, Claude Opus 4.7, Claude Opus 4.6 and Claude Sonnet 4.6. Priya should size her chat material for 500K tokens while she stays on Claude Opus 4.8. If she needs more in chat, Claude Opus 5 and Claude Opus 5.5 each provide 1M tokens.